Telling an agent that "a P1 incident was created for service X" takes arguments to narrow the subscription and a payload with a defined schema to carry the details. The built-in MCP notifications, such as `notifications/resources/updated` and the `list_changed` family, have no arguments, payload schema or payload; their whole message is that some URI or list is different now. In the Model Context Protocol, the feature that covers this need is the Beta extension MCP Events.